`workflows` and the `system` prompt divide one job between them in Claude Managed Agents (beta). Dynamic workflows let an agent start a workflow run, which handles work with many pieces, such as hundreds of documents. The `workflows` setting grants the ability to start such a run. A line in the `system` prompt supplies the timing by telling the agent when a run is called for. Turning the setting on without writing that line is a pitfall to avoid, and on the `multiagent_20261001` type the setting is on by default.